**The `Unsupported marketplace source type` error in Claude Code**

This message appears when a marketplace source has the type `skills-dir`, `hostPattern`, or `pathPattern` in a place that expects a marketplace to load. The command `claude plugin marketplace add` can't have generated the object, because it never builds those three types, nor `npm` or `settings`. The object was written in the `extraKnownMarketplaces` setting, where the types that load successfully are `github`, `git`, `url`, `directory`, `file`, and `settings`.